**Q: Google Workspace provisioning and SSO send Claude different emails. Exact settings to change?**

Point everything at the primary email in the Google Admin console. These steps are for Claude Enterprise plans and Console organizations using SCIM provisioning:

1. Under Apps → Web and mobile apps → [Claude app] → Auto-provisioning → Attribute mapping, map the email attribute to `primaryEmail`.
2. Under SAML → Service provider details, set Name ID to Basic Information → Primary email.
3. In the SAML Attribute mapping step, map the email attribute to Basic Information → Primary email.
4. Save all changes.

Saving is not the end of the job. An incremental sync won't update existing records after a mapping change, so trigger a full re-sync afterward.